**Advice column: "We already use a cloud platform client"**

*Our Rust service talks to Claude through one of the cloud platform clients in the `anthropic` crate. We want to add Managed Agents, and we have to create the agent in code. What should we check first?*

Begin with the client's module path. Among the crate's cloud platform clients, Managed Agents (beta) methods exist on `platforms::aws` and `platforms::google_cloud` alone. If your service uses any other cloud platform client, the methods are missing from it, and that settles the question before you write any agent code.

With a supported client, reach the feature through `client.beta()`. Agents are at `client.beta().agents()`, environments at `client.beta().environments()` and vaults at `client.beta().vaults()`. Leave headers alone, because each of these methods adds the beta header it requires.

Your imports follow those same resource names. Params for `agents()` calls, including the toolset types, are in `anthropic::types::beta::agents`, and the `environments` and `vaults` modules sit beside it. When a name is uncertain, read the crate's `api.md` or its source code.

As for creating the agent in code, treat it as the second choice. The recommended approach is version-controlled definition files synced with the CLI command `ant apply`. When code is unavoidable, run the `create` calls in a setup step and keep what they return:

```rust
// Each params value is built earlier in setup.
let environment_id = client.beta().environments().create(environment_params).await?.id;
let agent_id = client.beta().agents().create(agent_params).await?.id;
```

Store both IDs where the service can read them, and let later code refer to the agent and environment by those values.